An in-flight tool call canceled, its error result posted, and the work item set to `stopped`: a self-hosted Claude Managed Agents (beta) worker can do all three on SIGTERM or SIGINT without any setup from you. SDK workers built on `EnvironmentWorker` do not qualify, because that class installs no signal handlers and you must cancel it yourself. The worker type with built-in handling for both signals is the `ant` CLI.